**Q: What did hillclimb actually do when Anthropic tried it?**

Anthropic ran /claude-api hillclimb, Claude Code's iterative cost and performance search, on a customer support benchmark, starting from Opus 4.8 at its default (high) effort. The search first tried Opus 5 at low effort with prompt-audit applied to remove prompt anti-patterns, reaching 98.9% train accuracy at 2.6 cents per ticket. Next came Sonnet 5 at low effort: 1 cent per ticket, but 88.9% accuracy. After reading the failing train tickets, Claude added routing rules and a refund-cap cross-reference to the prompt, which brought Sonnet 5 back to 98.9% at the same cost. On 14 held-out tickets the search never saw, the final configuration scored 90.5% against the original setup's 78.6%, at about one fifth the cost.